**Decision guide: what a single-cell QC plot is telling you**

This guide follows the scverse QC guidelines of the single-cell-rna-qc skill, in the bio-research plugin of Anthropic's knowledge-work-plugins repository. Count depth means total UMIs or reads per cell, MT% is the share of counts from mitochondrial genes, and MAD filtering removes cells too many Median Absolute Deviations from the median.

**Histograms**
- Two peaks may reflect mixed cell types or quality issues. In count depth, they may mean that high- and low-quality cells are mixed.
- Cells at the low end of count depth may be empty droplets, debris or poorly captured cells. The typical range is 500-50,000 counts per cell, varying by protocol.
- A long tail is common for count depth, and MAD filtering handles it.
- A sharp cutoff may come from prior filtering or a technical artifact.

**Violin plots**
- The median is drawn as a line and the mean as a diamond, and they should be similar when the distribution is symmetric.
- A wide shape suggests high heterogeneity.

**Counts vs genes, colored by MT%**
- Expect a strong positive correlation, typically R² > 0.8.
- Points off the trend may be outliers.
- High-MT% cells often gather at low counts and low genes.

**Counts vs MT%**
- Expect a negative correlation, because dying cells have fewer counts.
- Vertical stratification may indicate batch effects.
- Cells that are high in both counts and MT% are suspicious.

**Genes vs MT%**
- The pattern resembles counts vs MT%, often with a weaker correlation.
- This plot helps identify cells with gene detection issues.